Marek switches between two Claude Code versions on one laptop. After going back to the older one, he lists his plugins and sees `installed_plugins.json holds a record under "<id>" that this version of Claude Code cannot read`. He worries that the file is corrupt and that his plugin setup is about to vanish.

`installed_plugins.json` is where Claude Code records installed plugins, and this message doesn't point to broken JSON. The record it names is valid JSON and sits under a valid plugin id; the running version simply can't parse its fields. The likeliest explanation is that a different version of Claude Code, possibly a newer one, wrote it.

His data is safe for now: as long as that record is present, the running version leaves the file unrewritten, so the record isn't lost. The first remedy to try is `claude update`.